A new maintainer spots a typo in an explanatory cell of a tutorial notebook. She wonders whether she should fix it there or hunt for some other file to change first.

For the knowledge-wiki quickstart in Anthropic's `claude-quickstarts` repository, the fix goes in the notebook. That quickstart, in `managed-agents/knowledge-wiki`, uses Claude Managed Agents to build a real M&A data room into a knowledge wiki and query it. Its `CLAUDE.md` guidance file states that the notebook, `distill_documents_into_knowledge_wiki.ipynb`, "is the source of truth and is edited directly." The maintainer opens that file and corrects the cell in place. One condition applies when she commits the change: the notebook's saved outputs record a real run, so she leaves them alone, neither regenerating them nor editing them by hand.